The web tools, `web_search` and `web_fetch`, have to be turned on in self-hosted Claude Managed Agents releases after 0.14.0, because their default is off. If your agents use them and you upgrade from 0.14.0 or earlier without doing so, the result depends on the agent. One that names either tool and leaves that tool on can't start sessions. Other agents lose the tools, and no error is raised.